**Is it right that the agent in riv2025-long-horizon-coding-agent-demo starts with the frontend and shared types, before any backend work?**

Yes. The agent build order in prompts/BUILD_PLAN_TEMPLATE.md, from Anthropic's archived riv2025-long-horizon-coding-agent-demo repository built for the AWS re:Invent 2025 demo, opens with this line:

```
Phase 1: Shared types + Frontend scaffold (React + Vite + Tailwind)
```

So the first phase creates the shared types, which the template's monorepo layout places in `shared/` as the source of truth for the API contract, along with a frontend scaffold built on React, Vite and Tailwind. Backend work comes afterwards, beginning in Phase 2a with the CDK infrastructure and stub Lambda handlers.